Registering and viewing keys is permitted by `RegisterKey`, `ListKeys` and `GetKey`, but attaching a customer-managed key to a workspace takes more: the KMS permissions for that particular key. Workspace work relies on `CreateWorkspace`, `UpdateWorkspace`, `GetWorkspace` and `ListWorkspaces`, and the console action is `AssumeConsole`. Together these eight actions serve the stages where you add cloud resources and turn the feature on for a workspace, which are parts 1 and 2 of setting up Enterprise Frontier Safeguards (beta) on Claude Platform on AWS.